In the Claude Code Migration Kit, the dependency-map prompt has the script, not judgment, compute two things from the dependency graph. One is the migration order, which is topological: files with no in-repo dependencies come first, and the order works upward from them. The other is the set of strongly connected components. Any component bigger than one file is called a cycle, and it migrates as a single batch.